The team behind a warehouse inventory assistant wrote a small wrapper that stamps the same beta header, `managed-agents-2026-04-01`, onto every Claude Managed Agents request. Sessions start normally, yet each attempt to create a place for the agent's long-lived notes comes back with a 400.

The wrapper causes the error. Memory stores, the public beta collections of text documents that persist across sessions, use their own header, `agent-memory-2026-07-22`. The SDK adds it automatically on `client.beta.memory_stores.*` calls in Python, so the wrapper's addition puts both headers on one request. A memory store request that carries both returns a 400.

The wrapper should leave `managed-agents-2026-04-01` off memory store calls. It still belongs on session calls, and attaching a memory store to a session counts as a session call, so that request keeps using `managed-agents-2026-04-01`.